An error while reading your organization's policy can stop Claude Code from starting Remote Control, which continues a local session on another device. The message for this case is "Couldn't verify your organization's Remote Control policy". Treat it exactly as you would treat "Couldn't verify Remote Control eligibility". Try again once the machine has network access, and to see details about what went wrong, use:

```bash
claude doctor
```